On the to-do list for a meeting-minutes summarizer sits a ticket titled "prepare data for the results page." The engineer who wrote it expects to merge each round's scores, conversations and change notes into some new format before anything can be displayed.

That ticket can be closed. In the `/claude-api hillclimb` workflow of the claude-api skill, each round of change-and-re-evaluate already writes `summary.json`, `results.jsonl`, a `traces/` folder and `change.*` files. The HTML report builder reads those same files, so nothing extra has to be produced. This holds for the full viewer, `build-report.mjs`, and for `build-report-lite.mjs`, used when the full one is not on disk. The engineer waits for the round's runner to exit, then runs the builder on the flow directory:

```bash
bun <skill-dir>/shared/evals/report/build-report.mjs .claude/hillclimb/<flow>/
```

Here `<skill-dir>` is the skill's base directory, and `node` works as well.